**Creating or changing an organization's RBAC group in Go**

Creating and editing a role-based access control (RBAC) group are both POST requests, and both yield a `*anthropic.BetaRBACGroup` with an `error` in the Anthropic Go SDK. The path tells them apart. Posting to /v1/organizations/rbac_groups makes a new group, which is the beta method `client.Beta.Organization.RBACGroups.New` with `anthropic.BetaOrganizationRBACGroupNewParams`. Posting to /v1/organizations/rbac_groups/{rbac_group_id} modifies the group with that ID, which is the beta method `client.Beta.Organization.RBACGroups.Update` with `anthropic.BetaOrganizationRBACGroupUpdateParams`.

```go
// newParams and updateParams are populated values of the two types above
created, err := client.Beta.Organization.RBACGroups.New(ctx, newParams)
updated, err := client.Beta.Organization.RBACGroups.Update(ctx, groupID, updateParams)
```